Two URNs matter when you update an authorization server's metadata for agents in Claude Managed Agents. The one ending in `jwt-bearer`, in full `urn:ietf:params:oauth:grant-type:jwt-bearer`, is added to `grant_types_supported`. The one ending in `wag`, in full `urn:ietf:params:oauth:grant-profile:wag`, announces support for workload authorization grants (beta, by request) and can be left out. If you include it, its place is `authorization_grant_profiles_supported`.